**One of our saved sessions gets the preserved-thinking error on every single request now. Is it dead?**

It can be recovered. Failing every time means the edit is stored in the session itself, so each request replays thinking blocks whose preceding conversation no longer matches. Apply the usual Claude API remedy: send `prefix_mismatch_behavior: "drop_block"` with the `thinking-binding-controls-2026-08-01` beta and store that choice with the session, or strip the invalid thinking by hand and leave it out. Thinking produced from that point on remains valid as long as nothing before it changes again.

Rescuing this session doesn't remove the cause. Track down the code that made the edit, or new sessions will break the same way.